**Three timestamps from one streamed reply**

A streamed Claude API reply yields three useful moments, each counted in seconds from just before the request went out: when thinking text first appears, when answer text first appears, and when the reply ends. The second is time to first token (TTFT) and the third is time to last token (TTLT). Generation speed, output tokens per second (OTPS), is not among them and comes from fitting the equation TTLT ≈ calls × TTFT + output tokens ÷ OTPS + additional latency to logged runs.

```python
message, marks = timed_stream(**request)
# marks keys: "thinking" and "text" (each left out if none came), and "done"
```

The Claude Cookbook's Python helper that collects these marks is `timed_stream()`.